**Benchmarking four models with bare requests: Fable 5.2, Opus 5.6, Sonnet 5.6, Haiku 5.5. Are they all starting from equal settings?**

Not for effort, the parameter that steers how much a model thinks. When a Claude API request leaves it unset, Claude Fable 5.2 runs at `high`. Claude Opus 5.6, Claude Sonnet 5.6, and Claude Haiku 5.5 each run at `medium`. A bare-request benchmark therefore compares one model at `high` against three at `medium`. Set effort explicitly if you want the same named level everywhere.

Should you add more models to the test, check each one's default effort value in the model comparison first. A model shown with no value doesn't support the effort parameter at all.